# Runbook: moving `ant` from Microsoft Foundry to Amazon Bedrock

This runbook is for a workstation where the Anthropic CLI (`ant`) currently uses Microsoft Foundry and should use Amazon Bedrock.

**1. Get a recent enough release.** Bedrock needs `ant` 2.15.0 or later, while Foundry needs only 2.6.0, so an install that handles Foundry may be too old. On Linux, WSL or macOS, this fetches the latest release without sudo:

```sh
curl -fsSL https://platform.claude.com/install/ant.sh | sh
```

On a Mac, Homebrew is an alternative install route: `brew install anthropics/tap/ant`.

**2. Know where Bedrock sits in the order.** `ant` uses the first credential source that matches. Once it has passed the API key, the auth token, a named profile and Workload Identity Federation variables, it tries the platforms in sequence: Claude Models on Google Cloud (Anthropic managed), Claude Platform on AWS, Microsoft Foundry, Amazon Bedrock. The active or default profile on disk comes last and applies only if every earlier step found nothing.

**3. Remove what selects Foundry.** Foundry is checked ahead of Bedrock, so leftover settings win. Unset `ANTHROPIC_FOUNDRY_API_KEY` and `ANTHROPIC_FOUNDRY_AUTH_TOKEN`, and remove `--foundry-resource` from scripts. Those three are the triggers. `ANTHROPIC_FOUNDRY_RESOURCE` by itself does not select Foundry.

**4. Clear the other earlier steps.** Look for Google Cloud or Claude Platform on AWS settings, and for anything in the first four steps, such as `ANTHROPIC_API_KEY`.

**5. Select Bedrock.** Set `ANTHROPIC_BEDROCK_REGION` or pass `--bedrock-region`. An active or default profile on disk can stay in place, because the Bedrock check comes before it.